Whether a session in the claude-quickstarts `openshell/` demo survives a broken sandbox depends on what broke. If the sandbox's `sleep infinity` main process died, probably because the agent running under the same user killed it, the next message starts over in a fresh sandbox whose `/workspace` is empty. If the gateway accepted `sandbox create` and the creation then failed, for example on an unpullable image, the session cannot proceed, and the remedy is a repaired image and a new session. In both cases `on-work.sh` deletes the sandbox with its `/workspace`, because OpenShell cannot start or stop a sandbox in `Error`.